Four next steps are offered to a user who has just received a competitor analysis. Claude can build a battlecard, meaning a one-page reference, for the sales team from the analysis, write messaging that exploits the positioning gaps it found, look more closely at one particular competitor, or set up a plan for competitive monitoring. Asking about these follow-ups after the brief is an instruction in the competitive-brief skill of Anthropic's marketing plugin.